**Q: If someone forgets to list a certification I need, I'm assuming the screening just drops them. Is that how it goes?**

No. The hiring-screener skill in Anthropic's small-business plugin tells Claude not to reject a candidate for a missing fact. Claude is to mark the candidate "cannot assess" and draft a short question to them. The skill contrasts the bad note "no EPA cert listed. Declined." with this one:

```
Candidate 23: cannot assess — 608 not mentioned, everything else scores
well. Drafted a two-line question. 4 candidates are in this band.
```

The skill reasons that people who are bad at resumes are not bad at the job, and that silently dropping them is how a small business loses the hire it wanted over a formatting problem.